**`@anthropic-ai/claude-agent-sdk` and its bundled Claude Code binary**

The TypeScript Agent SDK package, `@anthropic-ai/claude-agent-sdk`, bundles a native Claude Code binary for the platform it is installed on. The binary is delivered as an optional dependency. As a result, most installs work without Claude Code being installed separately. This is not universal: some installs do still need their own Claude Code install.